A developer of a bookkeeping assistant has the fake login working on her laptop and is tempted to load real ledgers to make the browser view look realistic. That login is the mock sign-in provider in the self-hosted Claude Managed Agents release, enabled on the Docker Compose stack by adding `docker-compose.oidc.yml` to `COMPOSE_FILE` so that the console has single sign-on.

Real ledgers don't belong there. The mock provider hands an administrator's token to anyone who reaches it, so it is meant for throwaway data only.

Who can reach it depends on the Docker setup. On Docker Desktop, the sandbox containers where agent tools run are among those that can. Under some Docker Engine releases before 28.3.3, machines on her network can as well. She fills the demo with made-up transactions.